**Q: If the numbers look rough one week, can the On-Call Kit handoff drop the health figures or tone them down?**

It cannot. In the `handoff` skill of Anthropic's On-Call Kit, "On-call health" is the required weekly metric, and Claude is told to "never omit it and never soften it". The stated reason is that this part of the handoff is how the whole setup is measured over time, and the skill points to `eval/replay.md` for that.

It reports incidents and pages versus last week, split by business-hours and off-hours. It also gives false pages, the rubber-stamp fraction (diagnoses acted on with no recorded verification step), and whether the trend is up or down.